How many titles could a small comics localizer ship in a month if its bottleneck eased? A business student drafting a report on digital publishing wants a before-and-after example to anchor that question.

The manga startup Orange offers one. According to Anthropic's case study, Orange increased its delivery capacity from 5 to 50 books per month with Claude, which the study calls a 10x improvement. Orange is a small company that delivers English-translated digital manga, and it got there by using Claude to automate complex translation tasks. The student can state the starting point (5 books a month), the end point (50 books a month) and the multiple (10x), and should note that these are figures Anthropic reported for Orange.